**How to account for every thinking block you resend to Claude**

A long-running agent on the Claude API sends its thinking blocks back on each turn. On models with preserved thinking, such as Claude Opus 5.5 or Claude Fable 5.2, not every block that leaves your server ends up in use. These steps show where the blocks went and what they cost.

1. **Record `input_transformations`.** This part of the response lists thinking blocks that the API dropped or let through. Save it beside each request, because a drop doesn't produce an error that would alert you.

2. **Budget for usable blocks as input.** Earlier thinking that the model can use remains in context, and it is billed as input.

3. **Don't budget for blocks lost to a model switch.** When the new model can't read a block, the API drops it for that request and doesn't bill it. Claude then answers without that reasoning. A request to Claude Opus 5.5 carrying Claude Fable 5.1's blocks is one such case.

4. **Know how `prefix_mismatch_behavior` is set.** A thinking block fails the prefix check when the `system` prompt, `tools` or an earlier message ahead of it has changed. This setting chooses the result: the request gets a 400 error, or the API drops the blocks that failed. Dropping spares you the error and has a cost of its own.

5. **Match each drop to an event.** A drop on the turn where the model changed may be a plain model mismatch. If the model and account were unchanged and failing blocks are set to be dropped, compare consecutive requests for edits to content that had already been sent.